`IZoomVideoSDKFileTransferBaseInfo` is the file transfer base info class of the Zoom Video SDK for Linux. In the Linux API reference of the Zoom plugin, a partner-built Claude plugin in the anthropics/knowledge-work-plugins repository, it opens a File Transfer group of three classes. The other two are `IZoomVideoSDKSendFile`, the send file interface, and `IZoomVideoSDKReceiveFile`, the receive file interface.